# Questions and Answers on the Code Review Plugin

**What is it, and where does it live?**
The Code Review Plugin is found at `plugins/code-review` in Anthropic's `claude-plugins-official` repository on GitHub. It automates pull request (PR) review by running multiple specialized agents in parallel, each auditing the changes independently from a different perspective. Confidence scores filter out false positives so that the posted feedback is high-quality and actionable.

**How does a Claude Code user get the command?**
The plugin's README states that the plugin is included in the Claude Code repository and that `/code-review` is automatically available when using Claude Code.

**What do the confidence scores mean?**
Every issue receives a score between 0 and 100. At the top, 100 means absolutely certain and definitely real, and 75 means highly confident that the issue is real and important. A 50 shows moderate confidence in an issue that is real but minor. Lower down, 25 means somewhat confident, for an issue that might be real, and 0 means not confident, a false positive.

**Which PRs is it meant for?**
The README recommends it for all PRs with meaningful changes, and for those that touch critical code paths, come from multiple contributors or need to comply with guidelines. It advises against using it on urgent hotfixes requiring immediate merge. Closed, draft, trivial automated and already-reviewed PRs are also on the list to avoid, and the command skips them automatically.

**Why is a review of a large PR slow?**
The README calls this normal for large changes. Its 4 independent agents run in parallel and ensure thoroughness, and it suggests considering smaller PRs in place of one large one.